**A transcript summarizer hits an unknown stop value**

A podcast tool feeds very long transcripts to Claude and asks for detailed show notes. Its response handler, written for Claude Sonnet 4, checks why each response ended and throws an exception on any value it doesn't recognize. On Claude Sonnet 5.6, the longest episodes now trigger that exception.

The handler is reading the stop reason, the value in a Messages API response that says why generation ended. When a response fills the context window, Claude Sonnet 5.6 stops with `model_context_window_exceeded`. Code migrating from Claude Sonnet 4, or from an earlier Sonnet model such as Claude Sonnet 3.7, needs that value added to its stop reason handling.

The developer adds a case for `model_context_window_exceeded`. What happens there is the application's choice. This tool marks the show notes as cut short so that an editor doesn't publish them as finished.